The status of Linked billing is beta for every model. On the Claude API, the Messages API supports it for all models, so requests to `claude-opus-5-6`, `claude-sonnet-5-6` or `claude-haiku-5-5` fall under the same beta status. The feature lets customers pay for Claude usage in your product through their own Claude organization. It is part of Claude Platform OAuth, a Beta Service: endpoints, parameters and behavior can change during the beta, and it might not be suitable for production use.